**Q: Which log setting hides the deprecated-model warning in Anthropic's TypeScript SDK? I've tried `'error'`, and I'm about to try a winston logger.**

None of the log levels hides it, and winston won't either. Deprecation warnings can appear at every level, including `'off'`, so even this client can print them:

```typescript
const client = new Anthropic({ logLevel: "off" });
```

For its warnings about a deprecated model or a deprecated `thinking` setting, the SDK uses `console.warn`. That holds even when you pass a custom logger through the `logger` client option. Your winston instance would receive the SDK's ordinary log messages, filtered by `logLevel`, while these particular warnings would still come out through `console.warn`.